# Engineering Log: Preparing a Trip-Planning Bot for Claude API Prompt Caching

**Morning.** The ticket asks for prompt caching on our Claude API trip planner. No markers yet. First job: trace the prompt assembly path, meaning find the places where `system`, `tools` and `messages` get constructed and list every input that flows into them. I found five inputs.

**Late morning.** Sorted the five by stability, using four classes:

- Never changes: the planner instructions and the tool definitions.
- Per-session: the traveler's destination and budget notes.
- Per-turn: the flight results attached to the current question.
- Per-request: the current time.

The classes dictate the layout. Never-changing content goes early, before any breakpoint (a `cache_control` marker that ends a cached prefix). Per-session content follows that global prefix and is cached per session. Per-turn content goes at the end, past the last breakpoint.

**After lunch.** Compared the rendered order with the stability order, and they disagree. The builder interpolates the current time into the header of the system prompt, so the most volatile input sits above the planner instructions. With the timestamp there, all the content below it is uncacheable regardless of markers, since stable content must physically come before volatile content. Took the time out of the header.

**Afternoon.** The two orders now match, so the breakpoints can go in at the stability boundaries, the points where content of one class gives way to a more volatile class. Here those are the end of the planner instructions and the end of the traveler's notes.

**Last step.** Audited the builder for silent invalidators, the inputs that alter prefix bytes without drawing attention, such as JSON keys that come out reordered.